The Account Intelligence breakout of Anthropic's agent-sdk-workshop teaches that the prompt determines how deep its renewal-briefing agent digs. The exercise contrasts two instructions on mock account A-2201 (Pelledryn Data Sciences). It pairs "Summarize the account" with reading the happy numbers and calling the renewal easy. It pairs "Check every interaction against the risk playbook before assessing health" with finding the note about the executive sponsor's departure, cross-referencing the playbook and flagging the risk.